**We're mapping controls for our sales cycle. Which assertions does Anthropic's audit-support skill attach to revenue, and are they the same for receivables?**

The two lists have no item in common. In its table of relevant assertions by account type, the audit-support skill in Anthropic's finance plugin gives revenue four key assertions: occurrence, completeness, accuracy and cut-off. Accounts receivable gets three: existence, valuation (with the allowance noted in parentheses) and rights. Identifying these assertions belongs to scoping, the first step in the skill's SOX 404 methodology, where significant accounts and their relevant assertions are determined before controls are documented and tested.